The manager of a public library's book-recommendation assistant assumes that resending old conversations for a test costs nothing, since they were paid for once. The developer has to correct that before checking whether Claude Mythos 5.2 keeps its earlier thinking blocks across turns, the behavior called preserved thinking.

Every `/v1/messages` request that `drop_block_probe.py` replays to the Claude API is billed. Estimate the spend as the number of requests multiplied by their input size at current rates, and fetch those rates instead of quoting remembered ones. Get approval once, for the whole measurement budget, before the first run.

Two flags cap a first run: `--max-requests` and `--max-conversations`. A pass with `--count-tokens --mode error` uses the token-counting endpoint, costs nothing, and marks breaks with 400s ahead of any paid replay.